**Active Incidents and Past Incidents: Two Uses of /risk-score Compared**

The `/risk-score` command in PagerDuty's Pre-Commit Risk Score plugin looks at both the present and the recent past. After mapping a repo to a PagerDuty service, it checks for active incidents, analyzes 90 days of incident history, and looks for correlations between the areas a developer is changing and the areas behind earlier incidents. The plugin's listing describes two situations that draw on different halves of this work.

| | Present-focused use | History-focused use |
|---|---|---|
| When to run it | Before committing changes to a production service | After modifying database migration files or authentication code |
| What is examined | Active P1/P2 incidents on the service | Structural risk signals in the diff, cross-referenced with past incident patterns |
| Time frame | Incidents ongoing now | The last 90 days |
| What is reported | A warning if the changes touch code related to the ongoing incident | Whether similar changes have preceded incidents |

In the first situation, the concern is an outage already in progress. P1 and P2 are incident priority levels, and the plugin checks for active incidents at those levels. Its warning is meant to help the developer avoid worsening the outage.

The second situation starts from the diff, which is the set of uncommitted changes. Once migration files or authentication code have been edited, the plugin picks out structural risk signals and compares them with patterns from earlier incidents. It then surfaces whether changes of a similar kind came before incidents within the 90-day window.

Both situations use the same `/risk-score` command.